# Missing from my Claude export: expected or recoverable?

After unzipping a Claude data export on a Free, Pro, Max, or Ultra plan, you may notice gaps. Some are intended, and others mean the content is somewhere else.

**A PDF or other file I uploaded.** This gap is expected. Exports contain conversation data, your account's user data, and voice recordings you've shared with Anthropic, but never the original files you uploaded.

**My Personal Finance dashboard.** The saved dashboard isn't part of exports yet.

**One of my monthly recaps.** Saved recaps are exported, but there are some exceptions.

**A recent chat.** Look in the other ZIP files, because some newer chats may be delivered separately. In those chats, long tool results may be cut short and some details omitted.

**Files that vanished while unzipping.** Different ZIP files can hold files with identical names, which may overwrite each other in a shared folder. Unzip again, giving every ZIP file its own folder. The same applies when a large export splits the artifact list into parts across several ZIP files.

**An artifact that isn't in the artifact list.** Two kinds are left out. Deleted artifacts aren't listed, and neither are legacy artifacts, meaning those made in a chat before September 16, 2026. For a legacy artifact, check the chat where it was made, since its text is usually there.